# Code review: a TypeScript handler for Claude file uploads

The pull request adds uploads to a Claude connector built on the low-level `Server` in `@modelcontextprotocol/server` 2.4.0. It uses the experimental MCP extension `io.modelcontextprotocol/files`, in which an upload takes two calls to the same tool.

```ts
server.setRequestHandler("tools/call", async (request, ctx) => {
  try {
    return await firstCall(request.params, ctx);
  } catch (error: any) {
    console.error(error.message);
    return { resultType: "complete", isError: true, content: [{ type: "text", text: error.message }] };
  }
});
```

**1. Every call is handled as the first one.** Branch on `ctx.mcpReq.requestState()`. A result of `undefined` means the first call, and anything else means the second. As written, the second call would get another upload request, which the server must not send. In the fix, `declared` holds the extension settings that the call declared.

```ts
const state = ctx.mcpReq.requestState();
return state === undefined
  ? await firstCall(request.params, ctx)
  : await secondCall(request.params, declared, ctx, state);
```

**2. The `catch` block swallows protocol errors.** Rethrow a `ProtocolError`. Only other errors become a `complete` result with `isError: true`.

**3. The error's text leaks.** That text can hold a URL. Log the error's type instead, and return a generic sentence.

```ts
if (error instanceof ProtocolError) throw error;
return {
  resultType: "complete",
  isError: true,
  content: [{ type: "text", text: "The tool failed. It might have done part of its work." }]
};
```

**4. Confirm the shape that `firstCall` returns.** Anthropic's sample refuses a file with inline `data`, using `resultType: "complete"` and `isError: true`. Otherwise it returns `resultType: "input_required"`, the `requestState` string, and under `_meta["io.modelcontextprotocol/files"]` an `uploads` list whose target looks like this:

```ts
{ fileId: file.id, url, headers: { "Content-Type": file.mimeType }, credentials: "omit" }
```